**Models supported by Claude Managed Agents**

Claude Managed Agents (beta) works with twenty model IDs, grouped here by family:

- **Fable:** `claude-fable-5-2`, `claude-fable-5-1`, `claude-fable-5`
- **Mythos:** `claude-mythos-5-2`, `claude-mythos-5-1`, `claude-mythos-5`, `claude-mythos-preview`
- **Opus:** `claude-opus-5-6`, `claude-opus-5-5`, `claude-opus-5`, `claude-opus-4-8`, `claude-opus-4-7`, `claude-opus-4-6`, `claude-opus-4-5-20251101`
- **Sonnet:** `claude-sonnet-5-6`, `claude-sonnet-5-5`, `claude-sonnet-5`, `claude-sonnet-4-6`
- **Haiku:** `claude-haiku-5-5`, `claude-haiku-4-5-20251001`

Two of these IDs end in a date suffix: `claude-opus-4-5-20251101` and `claude-haiku-4-5-20251001`.